**Why Claude stops before sending a reply**

Dana runs the front office of a landscaping firm. She asked Claude to answer a supplier's email and move Thursday's site visit, and Claude stopped to check with her before doing either. She wondered whether something was broken.

The pause is a built-in safeguard of the Microsoft 365 connector, which links Claude to Outlook, SharePoint, OneDrive, and Teams. In chat and in Cowork, Claude asks the user to confirm before it:

- sends or forwards an email
- sends a Teams message
- creates, changes, deletes, or responds to a calendar event
- sets an automatic reply

Dana confirms the email and the calendar change, and Claude carries them out. This confirmation applies outside the "Automatically approve" and "Skip all approvals" modes. A tool for which the user has chosen Always allow can also run without a prompt.